The error and details types for `plugin_name_taken`, `registration_pending`, `scan_failed`, `scan_pending`, `skill_name_taken` and `unsupported_charset` were renamed and relocated in Anthropic's SDK libraries, a change reported with version 2.20.0 (2026-12-14) of the `ant` CLI. For beta callers, these types lost their Beta prefix and moved out of the beta namespace. Plugin types that had been nested under each place they were used became shared named types.